A consultant setting up agent sandboxes for a client starts from the vendor's sample gateway file, turns on encryption, and wonders which settings the sample leaves out.

For NVIDIA OpenShell 0.1.2, the openshell-policy project in Anthropic's claude-quickstarts repository found three. A TLS gateway on the docker compute driver would not start without them, failing with:

```
gateway TLS requires guest_tls_ca, guest_tls_cert, and guest_tls_key in [openshell.gateway] when using the docker compute driver
```

OpenShell's docker deployment example, `deploy/docker/gateway.toml`, did not mention these keys, and `config preflight`, the command that checks a config before startup, passed without them. The project sets all three in its own `stack/openshell/gateway.toml`, which the consultant can follow. In its ISSUES.md, the project said it expected preflight to report the missing keys and the docker example to show them for a TLS gateway.